Claude Code workspace keys and legacy workspace keys react in opposite ways when a user is removed on Claude Platform. In the Claude Code workspace, which Anthropic creates automatically for Claude Code traffic, each key is bound to the member who created it and stops working once that member is removed. Workspace keys are legacy API keys without an owner, and they continue to work after a user is removed from the workspace.